To have tool calls executed automatically in a Python application, a developer passes the decorated Python functions themselves to the Anthropic Python SDK and loops over the messages that come back. Each function is first marked with `@beta_tool`, then listed in `tools` beside `model`, `max_tokens` and `messages`. The method that receives them is the beta `client.beta.messages.tool_runner`.

```python
from anthropic import Anthropic, beta_tool

client = Anthropic()


@beta_tool
def get_weather(location: str) -> str:
    """Get the weather for a given location."""
    return "68°F"


runner = client.beta.messages.tool_runner(
    max_tokens=1024,
    model="claude-opus-5-6",
    tools=[get_weather],
    messages=[{"role": "user", "content": "What is the weather in SF?"}],
)
for message in runner:
    print(message)
```